Half an hour a day is what every worker loses when a timesheet that has already subtracted lunch is handled as if lunch were still included. Asking how the sheet treats breaks heads off the mistake. The payroll-prep skill in Anthropic's Small Business plugin describes it as the most common upload error and instructs Claude to put that question for uploaded timesheets.